**Q: Under the single-agent-loop-kit's ownership model, my understanding is that a domain team owns its skills but still can't ship without the shared eval. Have I got that right?**

Yes. In Anthropic's single-agent-loop-kit, nothing new ships without a run of the shared eval. The upkeep step divides responsibility this way. One small central team owns three things: the system prompt, the shared end-to-end eval, and the review of anything new. Each domain team owns its skills and tools, names a person who is responsible for them, and ships an eval with each skill. A new skill from a domain team therefore arrives with its own eval, goes through central review, and needs a shared eval run.